A training manager is planning how to introduce an AI tool to staff in several countries and wonders whether a lesson on writing prompts is enough. Prosper Global's approach suggests a second skill. The humanitarian organization was piloting Claude in CARM, its Community Accountability Reporting Mechanism, where the staff member who handles feedback in a country is called a focal point. "The rollout is less about the technology and more about people," said Nayid Orozco, AI Solutions and Delivery Manager. "It means training focal points on how to prompt and, just as importantly, how to sanity check what comes back." Pace followed the evidence as well: at the time of the Claude case study, the team was expanding only as its testing gave it confidence.